A tenant whose landlord has kept his deposit wants to understand where he stands. He doesn't want a bare verdict; he wants to see what an answer rests on and how far it can be trusted.

The legal-research skill, part of the AI Lawyer plugin for Claude, researches a legal question with AI Lawyer and reports the answer together with its sources and its limits. The sources show him what supports the answer, and the limits show him where it stops.

This skill is meant for cases where a user asks what the law says, how a rule usually works, or what the options are in a legal situation. The tenant could phrase his request in any of those ways, for example, "How do deposit rules usually work, and what are my options?"